**Where to set OAuth client details in each MCP Inspector client**

How you give the MCP Inspector an OAuth client ID, a client secret, a metadata URL, a redirect URI or a client config file depends on which client is running. In the web client, these values go into the Client Settings dialog. In the CLI (`--cli`) and TUI (`--tui`) clients, they are passed as flags: `--client-id`, `--client-secret`, `--client-metadata-url`, `--callback-url` and `--client-config` respectively. Those flags exist nowhere outside the CLI and TUI.